**Q: I edited `outputStyle` halfway through a Claude Code session. I have to quit and relaunch before it counts, right?**

No restart is needed. When you change the `outputStyle` key during a session, Claude uses the new style starting with your next message.

The key names an output style, a saved set of instructions that changes Claude's role, tone, and output format. Suppose you began with the key unset, so Claude Code was using the default style, and then added this to a settings file:

```json
{
  "outputStyle": "Explanatory"
}
```

From the next message you send, Claude follows the built-in Explanatory style, which adds educational insights between tasks.